# Decision guide: can this MCP value be exposed in an HTTP header?

Use this guide when a Model Context Protocol (MCP) server runs over the Streamable HTTP transport and you want a gateway or load balancer to see a request value without reading the JSON-RPC body. It follows SEP-2243 (created 2026-02-04, status Final), which is a record of the accepted design; check the current specification for later changes.

**Is the value an argument of a `tools/call` request?**
The `x-mcp-header` annotation, which mirrors a parameter into a custom header, is available here and nowhere else. Tools are the one MCP primitive with an `inputSchema` that accepts JSON Schema extension keywords.

**Is it the target of `resources/read`?**
No custom header applies. The request takes only a `uri`, and the standard `Mcp-Name` header already exposes it.

**Is it an argument of `prompts/get`?**
It cannot be mapped with `x-mcp-header`. Prompt arguments are defined as a plain `{name, description, required}` array, which has no JSON Schema extensibility. Covering prompts and resources would mean giving them `inputSchema`-style definitions, a larger specification change that the SEP mentions only as a potential future extension.

**For a tool argument, will infrastructure actually use it?**
Tool authors SHOULD annotate only parameters that bring a clear infrastructure benefit. A region that a load balancer routes on qualifies; an argument that nothing but the tool reads does not.

**Can your infrastructure read headers?**
SEP-2243 reports support in all major load balancers (HAProxy, NGINX, Cloudflare, F5, Envoy/Istio) and in 9 of 11 popular rate-limiting solutions, and says most observability solutions can extract header data. Since two of those eleven rate limiters fall outside the count, confirm support in yours.